**I have a Claude Managed Agents session object in Python. How do I give it a task, print the reply and know when to stop reading?**

Open the stream, send a `user.message` inside the `with` block, and then iterate. The order matters, because the stream (beta) delivers only events emitted after it opens.

```python
with client.beta.sessions.events.stream(session.id) as stream:
    client.beta.sessions.events.send(
        session.id,
        events=[
            {
                "type": "user.message",
                "content": [{"type": "text", "text": "List the TODO comments in main.py"}],
            },
        ],
    )

    for event in stream:
        match event.type:
            case "agent.message":
                for block in event.content:
                    if block.type == "text":
                        print(block.text, end="")
            case "session.status_idle" | "session.error":
                break
```

The reply comes from the `text` blocks in each `agent.message` event's `content`. The loop exits on `session.status_idle` or `session.error`.